**How the tres-asc845-swap-reprice-skill fetches swap legs**

The tres-asc845-swap-reprice-skill in the TRES Finance plugin for Claude Code retrieves the subtransactions in scope with the TRES `subTransaction` query, requesting these fields:

```graphql
{
  id
  amount
  balanceFactor
  timestamp
  fiatValue
  isManualFiatValue
  belongsTo { id name }
  asset { assetClass { symbol } }
  tx { id identifier classification { activity } }
  flowRule {
    ruleName
    integrationAccount { name value }
  }
}
```

To avoid timeouts, it pages through results in batches of 50. The combined results are then saved to a JSON file, which the skill's orchestrator script takes as input.